When a Python Agent SDK session's rate limit status changes, the current state is delivered as a `RateLimitInfo` object stored under the field name `rate_limit_info`. Two strings accompany it: `session_id`, which names the session, and `uuid`, the unique identifier of this event. The message class that bundles these three values is `RateLimitEvent`. An illustrative handler reads them like this:

```python
def record(event: RateLimitEvent) -> None:
    print(event.uuid, event.session_id, event.rate_limit_info)
```